**Mocking the SDK in tests: which header do I assert for which method?**

*I record outgoing requests from our Claude Managed Agents code and want the tests to check the beta value. What rule does the Anthropic SDK follow?*

The SDK picks the beta header from the namespace, meaning the part of the method path after `client.beta`. Managed Agents is in beta, and the mapping is:

- `managed-agents-2026-04-01` for `agents`, `environments`, `sessions`, `vaults`, `deployments` and `deployment_runs`
- `agent-memory-2026-07-22` for `memory_stores`

For memory store requests, also assert that `managed-agents-2026-04-01` is absent, since both headers together return a 400. `client.beta.files` does not add the Managed Agents header, so a test of `files.list` filtered by `scope_id` should see it only when your code passes `betas: ["managed-agents-2026-04-01"]`.